Priya maintains a mixed fleet for a game studio: some Linux servers, several Macs, and a rack of Windows machines. She has a setup script that should run whenever Claude Code starts a cloud session on studio hardware, and she has to decide which machines to use and what form the script should take.

In Claude Code self-hosted environments (public beta, Team and Enterprise plans), sessions are executed by a runner process, and the machine it lives on, the runner host, is Linux or macOS. Her candidates are the Linux servers and the Macs. Both kinds of customization, wrapper scripts that start in place of the Claude Code binary and lifecycle hooks, run as executable files on that host. Priya puts her script on the runner host as an executable file. A minimal wrapper for a POSIX shell looks like this:

```bash
#!/bin/sh
# per-session setup goes here
exec "$CLAUDE_RUNNER_CLAUDE_BIN" "$@"
```